**A green test run that proves nothing**

A board-game scoring library, written by Claude across several context windows, passes all its checks. The developer distrusts the result: the tests were added after the code, no list of them exists, and she cannot tell whether any were dropped along the way.

With current Claude models, including Claude 4.6 and later models and Claude Haiku 4.5, the recommended order is tests first. Claude creates them before starting work and keeps track of them in a structured format such as a `tests.json` file, which leads to better long-term ability to iterate. The prompt should also remind Claude why the tests matter, giving the reason along with the rule:

```text
Create tests before starting work and track them in tests.json.
It is unacceptable to remove or edit tests because this could lead to missing or buggy functionality.
```